Deleting an organization's synchronized files has two activity types in the Compliance API: the start is logged as `org_sync_deleting_synchronized_files_started`, and the files having been deleted is logged as `org_sync_synchronized_files_deleted`. A request to delete one product's data for every member of the organization is logged as `org_product_data_deletion_requested`. Pass any of these values in `activity_types[]` on `GET /v1/compliance/activities` to retrieve the matching activities.